In programmatic tool calling (PTC) on the Claude API, a tool call made from Claude's script follows three steps. First, the code execution container that is running the script pauses. Next, the call is executed, either client-side by the developer's harness or server-side on Anthropic infrastructure. Last, the result is returned to the running code. It does not go to Claude's context, which is where standard tool use would place it.